**Where a site's local network permission is kept in Claude Desktop**

After a user answers whether an HTTPS site may reach an app on their computer or a device on their network, the answer is retained for that site. To find it, the user looks in the menu of the browser built into Claude Desktop. The entry there is kept separately for each site and is named "Local network access".